A subtitle-translation service feeds a film to Claude Sonnet 5.5 scene by scene in one long conversation, never waiting more than two minutes. Its developer chose the longest storage time for repeated context "to be safe."

The 5-minute setting of prompt caching on the Claude API fits better. Prompt caching lets later requests read an already-sent prompt prefix at a lower price. On Claude Sonnet 5.5, writing to the cache costs $2.50 USD per million tokens at 5 minutes and $4 USD at 1 hour.

Anthropic's 20-issue triage benchmark, run September 24, 2026, found the 5-minute setting 19% cheaper on average with no pauses (3% to 32% across three runs; the write prices predict about 20%). With 2-minute pauses, which stay inside the window, it was 21% to 24% cheaper in every run. The developer should switch new sessions to 5 minutes.